**Delivery and health of Claude telemetry destinations**

A Claude telemetry destination, the endpoint registered in the Console for Claude API spans (beta), receives OTLP/HTTP protobuf compressed with gzip. Delivery is at least once, so duplicates can occur and should be removed using trace ID plus span ID. The API marks the destination Healthy within about a minute of the first span. It disables a destination in three cases: the endpoint redirects, it resolves to a private IP, or it fails for 24 hours straight.